**Does the Qualia Connect plugin for Claude send messages and place title orders on its own, without checking with me?**

No. The plugin's Claude marketplace listing states that messages and orders are shown to you in full and sent only after you confirm. Qualia Connect is where real estate agents, lenders and other parties to a closing work with their title company. Through the plugin you can message the people on an order and place new title orders with a title company you work with, and in both cases you see the complete message or order before it goes out. The plugin also lets you read the documents that your title company shared.